Elena supports a research lab's document assistant, and a scientist reports that one dataset shows up twice in the file picker while another is missing. The server's own records contain each dataset exactly once. New datasets were being added while the picker loaded its list in several parts.

The Model Context Protocol (MCP) specification, version 2026-07-28, permits this outcome. Pages of a paginated list such as `resources/list` are fetched and cached independently, and MCP gives no cross-page consistency guarantee. If the underlying data changes between page fetches, a client may observe duplicates or gaps. A positive `ttlMs`, the freshness period in milliseconds sent with each page, doesn't prevent this, since servers MAY change data before it expires. Where the picker requires a consistent snapshot of the full list, Elena's client SHOULD re-fetch from the beginning, without a cursor.